`manifest_version` on a `PluginVersion` object, returned by Create Plugin Version in the Claude Plugins API, is the plugin manifest's `version` normalized for display. One leading `v` or `V` is dropped. The result is returned only if it is 1 to 64 characters long, starts with a digit and uses only ASCII letters, digits, `.`, `+` and `-`; otherwise the field is null. So `"v1.4.0"` comes back as `"1.4.0"` and `"latest"` as null. The API is for Claude Enterprise organizations, excluding Claude Console and HIPAA-readiness organizations.